User profiles change where enforcement can land on the Claude API. Anthropic ties every request to the organization that makes the call, so the usage of a single end customer (a customer who uses Claude through your product or platform) can lead to a restriction or a ban on your whole organization if you have no user profiles. Once end customer traffic is attributed to user profiles, a restriction or a ban can apply to one profile instead.